A photographer's cleanup agent proposes deleting duplicate shots, sometimes in the middle of the night when nobody is at the desk. On Claude Managed Agents with async tools, the decision logic belongs to the developer: `approve(call)` asks a person or applies a rule, and it should deny when unattended. The Python reference client wraps it like this:

```python
approval_lock = threading.Lock()

def confirm(call) -> None:
    try:
        with approval_lock:
            result = "allow" if approve(call) else "deny"
    except Exception:
        result = "deny"
    if result == "allow":
        approved.add(call.id)
    send({"type": "user.tool_confirmation", "tool_use_id": call.id, "result": result})
```

The lock means the photographer sees one approval at a time. Any exception, such as a broken prompt window, counts as `"deny"`. The call's ID enters `approved`, the set of calls this client allowed, before the `"allow"` goes out through `send`, a helper that posts one event to the session.